**I always assumed settings files win over everything, but my OTEL_RESOURCE_ATTRIBUTES seems to be ignored in sessions that the Claude desktop app starts. Can something override it?**

It can. When the desktop app starts a Claude Code session, a variable that is already set in the launch environment can take precedence over settings files, so the attributes you configured may never be sent. Check the Claude Code debug log, which can name a variable that was ignored.

Third-party Desktop deployments are a known case. If such a deployment names an OTLP endpoint (the address of an OpenTelemetry collector) in the environment it provides, that environment also carries Desktop's own `OTEL_RESOURCE_ATTRIBUTES`.